Sessions that name an environment keep it from being deleted in Claude Managed Agents (beta). A team that created an environment called `my-dev-env` and still has sessions pointing at it cannot remove it yet. Deletion becomes possible when the number of referencing sessions is zero. At that point the Anthropic Go SDK call to make is `client.Beta.Environments.Delete`.

```go
if _, err := client.Beta.Environments.Delete(ctx, environment.ID, anthropic.BetaEnvironmentDeleteParams{}); err != nil {
    panic(err)
}
```